In an event-ticketing monorepo, a maintainer writes, "Look at the Claude spend in `support/` and `jobs/`." A week later another teammate asks for the same review and names no folder. The two requests lead to different boundaries.

For a Claude API cost audit, named files or directories are the scope, so the first request covers only those two directories. With nothing named, the scope is every place the project calls the Claude API: request builders, agent loops and batch jobs.

Scope has two more parts in either case. The audit notes distinct traffic classes, such as an interactive path and a nightly job, because profiling, ranking and validation run per class. It also establishes the target platform (first-party Anthropic API, Claude Platform on AWS, Claude Models on Google Cloud (Anthropic managed), Bedrock, Vertex or Foundry), since feature availability varies.